Two kinds of background are collected for every confirmed meeting in a rep's week: a snapshot of the account and a profile of each attendee from outside the organization. The snapshot comes from the account-research skill, while the profiles come from the contact-research skill, with the work run in parallel where that is possible. The skill that directs Claude to combine them this way is weekly-prep-brief, part of the Common Room plugin in anthropics/knowledge-work-plugins.